**Hi! For cost planning I was going to assume each Claude Haiku 4.5 call thinks for exactly the budget I pass, say 4,000 tokens. Is that safe?**

No, because the figure isn't enforced. In extended thinking on the Claude API, `budget_tokens` is the value you set for thinking, but reaching it doesn't stop anything. With a budget of 4,000, Claude Haiku 4.5 may think for fewer than 4,000 tokens on one request and for more on another. The field that does act as a hard limit is `max_tokens`, so base any worst-case estimate on that number and treat `budget_tokens` as approximate. Extended thinking, the deprecated fixed-budget mode with thinking type `"enabled"`, works this way on every model that supports it.